Anthropic's Postman case study describes the API lifecycle of building, testing, documenting, and maintaining APIs as manual and fragmented. A developer working with an endpoint typically needs to write tests, generate documentation, update the OpenAPI spec, and keep everything in sync with Git, and each step is a separate task. At enterprise scale, across thousands of endpoints, this workflow creates drift: documentation falls out of date, tests don't match, and standards get applied inconsistently.